**Does the capitalization of my Anthropic organization ID matter when I label a Google Cloud KMS key for Claude?**

It does. When you set up a customer-managed encryption key (CMEK) for Claude with Google Cloud KMS, Anthropic's verification looks for one label on the key: `anthropic-org-<ORGANIZATION_UUID>` with the value `true`. The `<ORGANIZATION_UUID>` part is your Anthropic organization ID, written in lowercase. Use the bare UUID and drop the `org_` prefix. A key without that label fails verification.

You can copy the ID from the Organization page in the Claude Console settings, or from **Organization and access** under **Organization settings** in claude.ai. When you add the key in Claude, the dialog box shows the **Organization label**, so compare your key's label against it before clicking **Add**.